**Q: I understand "producer" and "grader" in the abstract, but I learn better from something concrete. Can you map them onto a real Claude workflow?**

Take an image-to-CAD workflow built with the Claude API, where a user supplies an image of a metal part and the app creates a 3D model. It's an example of the evaluator-optimizer pattern, in which a producer creates output and a grader evaluates it. The producer here is Claude using the CadQuery library to model the part and create a rendering. The grading step is Claude comparing that rendering against the original image. If the comparison turns up issues, the work goes back to modeling, and the cycle repeats until the grader accepts it.